What should a parking-app company search for when its Ruby, C# and Rust services all need to notice that the monthly spend cap for the Claude API was hit? So far, each team has guessed at a name.

The SDKs give every error code its own class or constant, named after the code. For `enforced_spend_limit_reached`:

| SDK | Name |
|---|---|
| Ruby | `Anthropic::EnforcedSpendLimitReachedError` |
| C# | `Anthropic.Models.AnthropicEnforcedSpendLimitReachedException` |
| Rust | `ErrorCode::EnforcedSpendLimitReached` |
| Go | `anthropic.ErrorCodeEnforcedSpendLimitReached` |
| Python | `anthropic.EnforcedSpendLimitReachedError` |
| TypeScript | `Anthropic.EnforcedSpendLimitReachedError` |
| Java | `com.anthropic.models.EnforcedSpendLimitReachedException` |
| PHP | `Anthropic\EnforcedSpendLimitReachedException` |

Each team places the branch for this code before any broader branch, because the Messages API sends the code with HTTP 429. Classes for other codes might sit in other namespaces. A code's class also does not catch an error event that arrives after a stream has started; there the code value is compared instead.